The marketing-monday skill in Anthropic's Small Business plugin ends its weekly growth brief with one line covering the week's headline and the three actions. Claude then offers the single most relevant next step with its exact trigger phrase, usually "win back quiet customers" (`/reactivate`) when the quiet-customer list is worth working. Up to two more offers may come from the table of the router, which matches plain-English requests to skills, such as "what should I promote?" (`content-strategy`) or "who should I call?" (`lead-triage`). The cap is three offers, and anything the owner declined this session is not offered again.